The `--plugin-dir` flag supplies a local dependency only to a Claude Code session that is started with it. Start a session without the dependency's flag, while that dependency isn't installed from its marketplace, and the plugin that relies on it stops loading, with an error reporting the dependency as not installed. Either install the dependency from its marketplace or include the flag again:

```bash
claude --plugin-dir ./my-dependency --plugin-dir ./my-plugin
```